**Each test case in my Claude summarizer eval points at a web page. Is there a field so reviewers see the link next to the prompt?**

Use `attachments` on the case's `results.jsonl` row. In the `/claude-api hillclimb` layout it is an optional list whose items have a `kind` of `"image"`, `"file"` or `"url"`, a `ref`, and an optional `alt`; the report shows them alongside the prompt. A second optional key, `meta`, takes an arbitrary dict that appears in the transcript header, which suits any extra details you want on view.

```json
{ "prompt_id": "case_04", "rep": 0,
  "attachments": [{"kind": "url", "ref": "https://example.com/article", "alt": "page to summarize"}],
  "meta": {"language": "en"} }
```

The full viewer renders attachments; the lite report doesn't.